**Q: Which people inside the company does `/matter-intake` expect me to name on a new matter?**

The internal owners step asks which internal stakeholders are involved, and it draws them from the landscape section of the litigation-legal plugin's config file, `~/.claude/plugins/config/claude-for-legal/litigation-legal/CLAUDE.md`. The `/matter-intake` skill (anthropics/claude-for-legal) lists a business lead with no condition attached. Three roles depend on the kind of matter: an HR partner if it is an employment matter, a comms contact if there is reputational risk, and the CISO if data or cyber is involved. A final "Other" entry covers anyone who does not fit those roles.